One tool is listed for the Claude marketplace entry that links Claude.AI assistants with the Revvity Signals scientific intelligence platform. That entry is Revvity Signals AI, whose stated purpose is natural language access to the Signals electronic notebook, and the lone tool it names is the Revvity Signals AI Connector.